Setting up imports for a Go file that talks to Claude Managed Agents involves up to two Anthropic packages. The main one provides the client, and it is installed with `go get github.com/anthropics/anthropic-sdk-go/v2`. A file that also configures the client, for instance with an explicit key, needs the package that defines `WithAPIKey`:

```go
client := anthropic.NewClient(
    option.WithAPIKey("your-api-key"),
)
```

That package is imported as `github.com/anthropics/anthropic-sdk-go/v2/option`, below the module path ending in `/v2`.